Kwame, an IT manager at a university press, wants to finish the admin setup for Claude today, although the gateway won't be opened to the internet until the network team's change next week.

Claude Tag's **Federated agent access** lets him connect without the connection check, the test that sends two tokens to the gateway. In the **Connect a gateway** dialog he selects **Skip the check**, fills in **Reason for skipping**, and clicks **Connect without the check**.

Skipping suits only a gateway that isn't reachable from the internet yet, as here, or one that can't yet accept a token for the **Control subject**. If it might accept tokens for a subject outside his organization, he must fix it before connecting instead.

Once the gateway is public, Kwame can run the check by removing the gateway and connecting it again.